**Q: I can't find `create` on `connector_request_blocks` in the Anthropic Python SDK. How am I supposed to add a block, and how do I lift it afterwards?**

The method is named `set`; this beta resource has no `create`. Calling `client.beta.organization.connector_request_blocks.set(directory_connector_id)` sends POST /v1/organizations/connector_request_blocks/{directory_connector_id} and returns a `BetaConnectorRequestBlock`. To remove the block, call `delete(directory_connector_id)`, which sends DELETE to that same path and returns a `BetaDeletedConnectorRequestBlock`.

```python
# client is your Anthropic Python SDK client
block = client.beta.organization.connector_request_blocks.set(
    directory_connector_id
)

deleted = client.beta.organization.connector_request_blocks.delete(
    directory_connector_id
)
```

A connector request block is addressed by its `directory_connector_id`, and that ID is the only argument either method takes.